**We already do a quick weekly look at the numbers. What would a monthly review add, going by Anthropic's metrics-review skill, and who should be there?**

The Monthly Metrics Review in the metrics-review skill of Anthropic's product-management plugin goes deeper into trends, progress against goals and strategic implications. It runs 30-60 minutes and includes the product team and key stakeholders. Attendees go through the full scorecard of L1 metrics (the product's health indicators) with month-over-month trends, progress against quarterly OKR targets, cohort analysis to see whether newer cohorts perform better, feature adoption for recent launches, and segment analysis to spot divergence between user segments. The session should end by identifying 1-3 areas to investigate or invest in, and priorities get updated if the metrics reveal new information.